Claude Startups exists, Anthropic says, because the company believes that the benefits of AI will reach most people through the companies that build on top of models, rather than through the models alone. In its October 6, 2026 announcement about this program for founders building on Claude, Anthropic added that this belief makes partnering closely with founders and developers central to its mission.